After a long chat with Claude about a new app feature, product manager Wen wants the plan as a proper spec her team can open, not another chat reply.

Claude Docs produces that: a rich-text document saved to her account. From a conversation, she can ask directly ("Turn the plan we just worked through into a product spec I can share with the team"), start her request with `/docs`, or select "Output" then "Docs" from the message box.

The Artifacts tab is the other starting point:

1. Go to the Artifacts tab. If the library appears instead, open it and select "Artifacts" if tabs are shown. If no templates are on the page, click "New" in the top right.
2. Select a Docs template from the gallery.
3. Describe the doc.

On Enterprise plans, Claude Docs turns on by default on October 15, 2026, and owners can enable it earlier.